**Q: I added our production MCP URL, the one in the Connectors Directory, to test Enterprise Managed Auth, but there's no Auto-connect row. Is something broken?**

The URL is the likely cause. A connector at your listing's URL shows the **Auto-connect** row only after Anthropic marks the listing as supporting Enterprise Managed Auth or enables it for your organization.

For testing, add your MCP server as a custom connector for the organization, and since the server is already in the Connectors Directory, give it a URL that differs from the listing's, such as a staging deployment. The test organization must be on a Claude Team or Enterprise plan, with you signed in as an Owner or Primary Owner. Anthropic marks only Verified listings as supporting the feature.